**Q: One of our analysts is in two groups on Claude Enterprise. One group's custom role blocks Slack and the other allows it. I figured the block wins, since the stricter setting usually does. Correct?**

Not between roles. When a member's groups give them more than one custom role, the most permissive grant for each tool applies. Connector permissions are additive across roles, the same as capabilities. Your analyst's role grant for Slack is therefore the allowing one, and the "Blocked" setting on the other role doesn't take it away. The stricter-wins rule comes in at the next step, where that combined grant is compared with the organization-wide tool policy under Organization settings > Connectors. To block Slack for this person through roles, none of their roles can grant it.